**Q: Can a Managed Agents vault credential fill in an API key that goes in the URL, like `?api_key=...`?**

It can't. A vault credential gives the sandbox a placeholder that is swapped for the real secret at egress, and its `injection_location` field says where that swap may happen. The field has exactly two flags, `header` and `body`:

```
injection_location: {header: true, body: false}
```

No query-string option exists, so a key in `?api_key=...` is never substituted, and APIs that accept only query-parameter auth can't use environment variable credentials. The road trip planner quickstart notes the consequence: if its agent falls back to the National Park Service's `?api_key=` form, the request goes out carrying the placeholder.